**Does the parent organization's key work for tag reports?**

*We have a parent organization with several child organizations, and I figured the parent's key could produce one cost report broken down by project tag for all of them. It returns `400`. Am I missing a parameter?*

The key is the problem. With a parent organization's key, the Usage and Cost Analytics API returns a `400` error for a request that groups by project tag or filters by project tag. Make those requests with each child organization's own Analytics API key instead, so each child's tag report is requested with the key belonging to that child. Reporting by project and project tag is in beta and uses the header `analytics-usage-cost-2026-08-24`.